**Reply to an auditor who sent a sample of Access Transparency events**

Thank you for the sample. Here is how we checked it and what the result covers.

Claude Platform keeps a signed, append-only transparency log of our Access Transparency events. The feature is in beta. We used Anthropic's verifier, `axt-verify`, with its `events FILE` command, which tests whether each event in a file is committed in the log under the current checkpoint, the log's latest signed commitment.

The sample belongs to one of our child organizations, so we passed that child's UUID with `--org`. We took the UUID from the Claude Console by switching to the child in the account menu at the bottom of the sidebar and opening `platform.claude.com/settings/organization`. The parent organization's list of organizations is the other Console location. We did not copy it from Compliance API responses, because those are the material under test.

All events but one verified. The most recent one had an index beyond the latest published checkpoint. The command waited up to a minute for a covering checkpoint, reported the event as not yet covered, and ended with exit status `3`. We will repeat the check. If two runs at least a day apart both report it uncovered, we will escalate it as a verification failure, the same as status `1`. Our scheduled `axt-verify run` settles such events differently: it records them, retries on later runs, and fails them after 24 hours.

You asked whether this shows that the Activity Feed still serves the older events unchanged. It does not, because `events FILE` never re-reads the feed. For that question we will re-export the range, compare it with the copies we kept, and run the re-export through `events FILE` too.